**What lets an agent branch, commit and push?**

Creating a branch, committing to it and pushing it are the steps that lead up to a pull request. A Claude Managed Agents agent can carry out all three when it is connected to the GitHub MCP server, which is the route for pull request work in this beta feature. The agent declares the server, and the session mounts the repository. One condition applies to a `limited` environment: session creation returns a 400 error if the server's host is missing from `allowed_hosts`, unless `allow_mcp_servers` is `true` in the environment's networking.